Turning on web search or web fetch in the settings of a self-hosted Claude Managed Agents server creates no new connection from the server itself. Both tools are disabled until you do that, and the service that answers model calls runs them, provided it offers them. To reach models, the server may also contact the services that issue its model-call credential (when a service supplies it) and a cloud provider's model-listing service (when models are listed on a separate service). The service that answers the calls is the inference provider.